**What do Claude Opus 4.5 and Claude Opus 4.1 integrations need for Claude Opus 5.6 that later models don't? We have Java services on both.**

For both models, remove prefilled assistant turns, which Claude Opus 5.6 rejects, and replace `output_format` with `output_config.format`. Java and PHP write it `outputConfig.format`, Ruby `output_config.format_`, and C# and Go `OutputConfig.Format`.

Messages API code from Claude Opus 4.1 has two further steps. Update the text editor tool if you use an earlier version, and handle the `model_context_window_exceeded` stop reason. In Python the check looks like this:

```python
response = client.messages.create(...)

if response.stop_reason == "model_context_window_exceeded":
    # Handle this stop reason
    pass
```

These come on top of the steps shared with other starting models, such as removing sampling parameters.